Hugo runs one agent for many users across many machines and wants the system prompt to be cacheable. He uses `excludeDynamicSections` in the Claude Agent SDK for TypeScript, and he is unsure where the instructions about the agent's memory end up.

Version 0.2.119 settled this. It changed `excludeDynamicSections` to keep the static auto-memory instructions in the cacheable system-prompt block. Only two kinds of content are relocated to the first user message: the per-user memory directory path and the per-machine environment values.

The division follows what varies. The static instructions stay in the block that can be cached, while values tied to a particular user or machine move out of it. On 0.2.119 or later, Hugo should expect the auto-memory instructions in the system prompt and the memory directory path in the first user message.